Thirty days of data retention was mandatory for the most capable model that Anthropic offered to all customers on June 9, 2026, so zero data retention was not an option with it. That model was Claude Fable 5, called as `claude-fable-5`. It produced up to 128k output tokens, had a context window of 1M tokens by default, and kept adaptive thinking on at all times. The same three traits applied to the model launched beside it for Project Glasswing participants, Claude Mythos 5, whose ID is `claude-mythos-5`.